**503 errors from activate or attach**

A 503 error without `error.details.error_code` means Anthropic couldn't run its check on your bucket. Two Claude Admin API requests for customer-owned storage, part of Enterprise Frontier Safeguards (beta), can return it: activating an External Storage (Anthropic's record of your bucket) and attaching the bucket to a workspace. Send the request again in a few minutes. Should the 503 keep coming back, contact your Anthropic account team.